# How to caption a multi-segment UGC ad with the QuickDesign skill

QuickDesign is a command-line tool for generating AI images and videos, and its skill in the anthropics/claude-plugins-community repository tells Claude how to add burned-in captions, meaning text rendered into the video frames. The steps below follow the skill's auto-subtitle reference for a UGC (user-generated content) style ad built from several clips.

**1. Generate every clip without text.** Seedance is one of the video models that the CLI can use, and the QuickDesign README lists Seedance 2.0. The skill forbids Claude from letting Seedance burn subtitles through the prompt. Under the skill's `no-music-no-subtitles.md` rule, each Seedance prompt must carry this line:

```
No subtitles, no captions, no on-screen text overlays
```

**2. Join the segments first.** Captioning waits until the clips have been concatenated into one file. Subtitling the pieces one by one is ruled out, because only a pass over the final concat keeps the caption timing continuous.

**3. Caption the joined file.**

```bash
quickdesign video subtitle ./final.mp4 -o ./final-subbed.mp4 --wait
```

**4. Check any font request.** The `--font` flag should receive a Google Font name and nothing else, since fal, the service that runs the subtitle endpoint, pulls fonts from fonts.google.com only. When a user asks for a custom font, Claude is told to fall back to a similar Google Font.

Step 3 was a separate command when the reference was written. A flag named `--auto-subtitle <style>` was planned for `quickdesign video generate`, meant to run captioning automatically after the final concat, with `--no-auto-subtitle` as the opt-out, but it had not yet shipped at that time.